**SDK streaming helpers versus raw events when a Claude stream pauses**

With the SDK's streaming helpers, an unfinished block ends up in `incomplete_content` (the list for such blocks), because the helpers take it out of `content`. A client that parses events on its own doesn't get that list filled, since a stream under the Resumable Messages beta doesn't populate it. That client has to keep the block out of `content` itself, and the cue is the `incomplete` field, which is `true` on the block's `content_block_stop` event:

```json
{"type": "content_block_stop", "index": 1, "incomplete": true}
```